**Q: Besides name, description and schema, is there anything else I can attach to a tool definition in the Claude API?**

Yes. Any single tool definition in the `tools` parameter can carry optional properties, among them `cache_control`, `strict`, `defer_loading` and `allowed_callers`. Those four are part of the set rather than all of it, and none is required for a definition.

Note the word "single". The computer use and browser use tools are client toolsets, where one unnamed entry declares a fixed group of member tools, and they place these properties differently: `cache_control` and `allowed_callers` go on the toolset entry, and `defer_loading` is set per member.